Two reports that refuse to line up are puzzling the developer of a logistics-quoting tool. The tool has Claude execute code to calculate freight options, and its busiest customers are served on Priority Tier. The spending report lacks the priority traffic, while the token report says nothing about executed code.

Both gaps are by design in the legacy Usage and Cost API for Claude Console organizations, whose two endpoints have different coverage:

- Code execution appears in the cost endpoint, `/v1/organizations/cost_report`, and is not included in the usage endpoint.
- Priority Tier is tracked through the usage endpoint, `/v1/organizations/usage_report/messages`. Its costs use a different billing model, so the cost endpoint leaves them out.

A full picture for this product takes one call to each endpoint, both made with Admin API credentials.